**`source.application` and `source.client` are advisory**

The Inference hooks fields `source.application` (the Claude product) and `source.client` (the kind of app) are advisory routing metadata, not a trust boundary. Both can depend on what the app reports about itself, and Anthropic doesn't verify that report. An AI security server, the HTTPS service that returns allow or deny verdicts for a Claude Enterprise organization, shouldn't rest a security-critical policy decision on these two fields alone. Inference hooks are offered only to Enterprise organizations.